**Testing rule in the `backend-conventions` skill**

`backend-conventions` is a sample skill of house rules for a backend monorepo, included in the `coding-agent` example of the GitHub repository anthropics/terraform-provider-anthropic. The second bullet of its `SKILL.md` file covers tests:

```markdown
- Tests live next to the code as *.test.ts and run with `pnpm test`.
```

The rule settles three things for the agent. Test files are placed next to the code, their names match the pattern `*.test.ts`, and the command that runs them is `pnpm test`.